**Holding case and rep fixed to isolate a change**

Pinpointing the behavioral effect of an edit to a Claude-powered app means varying only the round. In `/claude-api hillclimb`, the analyzer (the reader of transcripts between rounds) picks one case and one repetition, then compares the two conversations turn by turn. Every turn has a `role` of `system`, `user`, `assistant`, `tool_call` or `tool_result`, and follows the shape `{role, content, thinking?, name?}` inside a JSON list. For case 17, rep 0, the files compared are `baseline/traces/case_17_rep0.json` and `v2/traces/case_17_rep0.json`.